**A coworker says the Console has a screen for debugging Claude Managed Agents sessions. Where is it, and why might someone on our team not get in?**

That is the session viewer. In the Console sidebar, choose **Managed Agents**, then **Sessions**. Access is limited to Developers and Admins, so a teammate with neither role can't use it.

It needs no code, which makes it the place to start debugging before you parse the event stream yourself. The first thing you see is a session list showing each session's ID, name, status, agent, tokens in and out, and cost. You can search that list by ID, and filter it by status or by created.